**On-call notes: four reports and their likely causes on the Claude Platform**

**"Our parser failed on a structured outputs response after a model upgrade."**
Look at the stop reason. `schema_enforcement_failed`, introduced on December 21, 2026, means that the output didn't match the developer's schema. It occurs in rare cases on models later than Claude 5.5, for structured outputs and for strict tool calls. Add handling for it and update the SDK. Both steps belong before a model switch.

**"The MCP tool returns a chart, but no image shows up."**
Check the beta header. Images from MCP tools launched in beta for the MCP connector on December 18, 2026. With `mcp-client-2026-11-21`, Claude receives the images that a tool returns, and the response includes them in the `mcp_tool_result` block.

**"One old proxy can't complete a TLS handshake with the Claude API."**
On December 18, 2026, Anthropic announced a move to P-384 keys for the certificates of the Claude API, the Claude Console, and claude.ai. Most clients were unaffected. A client or proxy on TLS 1.2 without P-384 needs TLS 1.3 or P-384 enabled. Prefer TLS 1.3, which is recommended and which the Claude API will require in the future. If the proxy pins Anthropic's certificates, check the pins.

**"Claude Enterprise `chat` costs fell with no drop in activity."**
Since December 18, 2026, some Claude Science plugin use counts under `science` rather than `chat`, `cowork`, or `chat_cowork_unified` in the Usage and Cost Analytics API and the Claude Enterprise Analytics API's usage and cost reports. Add `science`, which also covers the Claude Science app, to the filter. Earlier usage did not move.